One user wants a Python programming video created and posted with no further involvement. Another wants to choose the video's initial image first, so the agent produces a sample image, waits for approval, and only then builds the video. The same four tools (`bash`, `generate_image`, `text_to_speech`, `post_media`) serve both users in the social media video agent example from the Claude Academy course on Claude with Google Cloud's Vertex AI. This range, from end-to-end automation to collaboration, results from giving a Claude agent reasonably abstract tools.